Every week, Oluwaseun runs the same three chores for a chosen environment: a setup script, a look at that environment's settings file, and a final program. He would like one Claude Code slash command, packaged in a plugin, to do all three from a single word.

The multi-step workflow pattern in the plugin-dev command-development reference (anthropics/claude-plugins-official) fits:

```markdown
---
description: Complete plugin workflow
allowed-tools: Bash(*), Read
---

Step 1 - Prepare: !`bash ${CLAUDE_PLUGIN_ROOT}/scripts/prepare.sh $1`
Step 2 - Config: @${CLAUDE_PLUGIN_ROOT}/config/$1.json
Step 3 - Execute: !`${CLAUDE_PLUGIN_ROOT}/bin/execute $1`

Review results and report status.
```

Lines with `!` and backticks run bash, and `@` references a file. `${CLAUDE_PLUGIN_ROOT}` is the plugin directory's absolute path, and `$1` is the first positional argument, which here also picks the config file's name. The variable combines with several arguments too:

```markdown
Run: !`${CLAUDE_PLUGIN_ROOT}/bin/process.sh $1 $2`
```